# Pull Request Comments: One Change, Two Kinds of Lever

*The pull request, titled "reduce Claude API costs", adds `cache_control` markers to a research agent's requests and lowers the effort setting in the same commit. No eval results are attached.*

**Comment 1: please split this.** The two edits belong to different classes. Prompt caching is a free win: the bill drops and output quality is untouched. Effort is a tradeoff lever, in the same group as budgets, model choice and multi-model architectures, all of which give up some intelligence to save money. Free wins come first and tradeoffs after them, so the caching work should land on its own.

**Comment 2: how were the marker positions chosen?** They look like guesses, and `cache_control` markers shouldn't be improvised. Caching depends on the prefix-match invariant, so what gets reused is the leading part of the request that is byte-stable from one call to the next. Classify the agent's inputs by how stable they are, then compare the layout with the known breakpoint patterns and anti-patterns. Dynamic content above a breakpoint is one cache-breaker to check for.

**Comment 3: the effort change has no quality number.** As written, merging would trade accuracy for cost with nobody noticing. Bring it back as a separate proposal that shows the measured quality cost beside the saving, and let the owner of the workload accept or decline it explicitly.

**Comment 4: the measurement has a price too.** Getting that number requires a baseline run and a validation pass for each lever. All of them call the model and are billed as real API spend, so get sign-off before starting them.